**`data/ca.crt` and `data/ca.key` at renewal time**

`data/ca.crt` and `data/ca.key` are the existing CA files that sign a fresh server certificate for a Claude Platform MCP tunnel (research preview) installed without programmatic access. Anthropic's Helm chart deploys no cert-renew CronJob in that mode. Do not regenerate the CA. Run the commands from the `mcp-tunnel/` directory kept after install; the proxy then hot-reloads the certificate from the Secret mount.

```bash
export TUNNEL_DOMAIN=YOUR_TUNNEL_DOMAIN_HERE
openssl req -new -key data/tls.key -out /tmp/server.csr \
  -subj "/CN=${TUNNEL_DOMAIN}"
openssl x509 -req -in /tmp/server.csr \
  -CA data/ca.crt -CAkey data/ca.key -CAcreateserial \
  -out data/tls.crt -days 90 -extfile data/tls.ext

kubectl -n mcp-tunnel create secret generic mcp-tunnel-cert \
  --from-file=tls.crt=data/tls.crt --from-file=tls.key=data/tls.key \
  --dry-run=client -o yaml | kubectl apply -f -
```